# Troubleshooting Claude Sheets: options you can't find

Claude Sheets is the spreadsheet built into Claude, in beta on Pro, Max, Ultra, Team, and Enterprise plans. Each symptom below comes from a current limitation of the beta, not from a mistake in your sheet.

**"I want a dropdown cell that accepts several choices."** Multi-select dropdowns haven't arrived in Claude Sheets yet. Regular dropdowns do work: right-click a cell, select "Insert," then select "Dropdown." If the values are colleagues and you are on a Team or Enterprise plan, type @ in a cell and pick a person from your organization, since such a cell can hold several people.

**"There is no PDF choice when I export."** Claude Sheets can't export to PDF yet. The two download formats are .xlsx and CSV.

**"My dashboard won't read from my sheet."** Docs, decks, and dashboards can't take a sheet from Claude Sheets as their data source.

**"I can't open Claude Sheets in Claude Code."** Claude Code doesn't offer Claude Sheets. Use one of the supported platforms instead: web, desktop, Claude for iOS, or Claude for Android.

**"Sheets is missing on a supported platform."** On Enterprise plans the feature is off until an Owner or Primary Owner turns it on in Organization settings > Artifacts. On Team plans it is on by default but can be turned off there.